**Q: My old MCP App widget has figured out that a newer copy exists. Is greying it out enough?**

Greying it out is only one of three steps. In the supersession pattern for MCP Apps in Claude, copies of a widget announce a server-minted ordering key on a shared `BroadcastChannel`, and any copy that sees a younger sibling marks itself superseded. A superseded widget greys out its UI, disables its buttons, and short-circuits all calls that mutate model context or inject messages. The third step matters because every live copy can send messages and model-context updates on its own, so a widget that merely looks inactive could still be feeding data to Claude.